A legal operations manager knows her team raises urgent problems in a Thursday meeting and nowhere else, and she wants any tool they use to respect that habit. During setup of the ip-legal plugin from Anthropic's claude-for-legal repository, the cold-start-interview skill has Claude ask how people escalate today: Slack, email, a ticket, or a standing meeting. It also asks what turnaround is realistic, offering same day, 24 hours, or end of week.

Her answers go into the practice profile, the file describing how the team works. Claude is told to record them as escalation routing inside `## Enforcement posture`, not as a separate section, so that heading is where she finds them later. The skills that produce trademark clearance, freedom-to-operate (FTO) or open-source (OSS) findings use this routing.